`denyRead` and `allowRead`, both under `sandbox.filesystem` in Claude Code, work as a pair: the first blocks reads by sandboxed commands and the second re-opens chosen paths. Placed in project settings, this configuration limits what sandboxed commands can read in the home directory and keeps the project readable:

```json
{
  "sandbox": {
    "filesystem": {
      "denyRead": ["~/"],
      "allowRead": ["."]
    }
  }
}
```

The file matters, because `.` resolves to the project root in project settings and to `~/.claude` in user settings.